A reading specialist who works one-on-one with struggling readers knows that the right help depends on what the child does at that second. She is skeptical that software can choose a response on the spot instead of following a fixed script, and she wonders whether young children can talk with it aloud.

Anthropic's customer case study on Amira Learning describes its reading tutor, Amira, doing both with Claude's assistance. Amira decides, in the moment, how to coach a student, and it provides hundreds of science-based interventions that support reading growth. It also implements voice-based AI dialogues and comprehension conversations for elementary students. In those dialogues, which Claude powers, Amira asks students questions about passages they have read, focusing on skills aligned with educational and state standards.